**Controlling feature access by group in Claude**

An organization may want access to Claude features to depend on which group a member is in. On an Enterprise plan this is possible, and only there. The members concerned carry no built-in permissions at all: everything they can reach comes from what has been assigned to their groups. Their role is set to "Custom", and the group-level assignments that grant their access are called custom roles.